**A tool runner whose results never arrive**

A real estate analytics team wrote a process that executes tools for its agent and reports the output back. For convenience they launched it inside a `limited` cloud sandbox, and its reports start failing with 400.

The process is a self-hosted worker in Claude Managed Agents (beta, header `managed-agents-2026-04-01`). A worker sends its tool results as session events, and sending session events is a call that fails from a `limited` cloud sandbox regardless of which organization owns the credential. The worker's calls follow the same rule: 400 for the session's organization, and 400 or 403 for another organization.

The session events error reaches sandboxes in stages from December 14, 2026. The team runs the worker outside the `limited` cloud sandbox, and does so for every copy, including those whose results still get through.